A digest reported by the registry can point to a replaced chart, so it isn't a safe value to paste into a Helm command for a Claude Enterprise MCP tunnel. The trustworthy references are the records that you kept and the list of MCP tunnel releases. Check two things in the command against them: the chart version and the digest. When neither is wrong, the next step is your Anthropic account team. This is the procedure for a Helm run that halts with `chart reference digest mismatch`, and a research preview tunnel needs release 3.0.0 or later to use it.